**Agent session stopped making progress about six hours in, and nobody had touched it. This is Claude Managed Agents on Claude Platform on AWS. Bug?**

That's expected behavior. On Claude Platform on AWS, 6 hours is the longest a Claude Managed Agents session can run autonomously, meaning without any user events. Past that point the session requires reauthentication before it continues. To reauthenticate, send the session a user-role event, and any user-role event counts. This reauthentication step is one of the ways Claude Platform on AWS differs from first-party Claude Managed Agents, so long-running jobs ported from the first-party service need something in place that sends the event.